A founder with no legal training wants to finalise the record of yesterday's board meeting and asks for a clean copy ready for adoption.

Step 4.5 of the board-minutes skill, in the corporate-legal plugin of Anthropic's claude-for-legal repository, is a consequential-action gate that applies before minutes are adopted as final. Claude reads `## Who's using this` in the plugin's CLAUDE.md. If the Role is Non-lawyer, the skill has Claude ask whether the draft has been reviewed with an attorney. The reason it gives is that adopted minutes are the official record of what the board decided and the primary evidence of authorization for the actions taken at the meeting.

Claude is told not to produce the final adoption-ready version without an explicit yes. A marked-DRAFT for attorney review is fine, so the founder can still receive one to take to a lawyer.